New to a 3D-printing marketplace, a tech lead wants a diagram of all the GitHub code that Claude can touch from the design team's Slack channel. She plans to generate it from a single API read and title it "complete access".

The read fits as a starting point. The team's Claude Tag Bundle, which can give Claude repository access wherever it is attached in Slack, has two lists, and one request to the Claude Tag API returns both: write access in `repositories` and read-only access in `read_only_repositories`. The API is in beta for Claude Enterprise organizations only, and reading needs an Enterprise Admin API key with the `read:claude_tag` scope.

Those lists aren't a full audit. A Bundle can hold access that they omit, such as to a personal account's repositories, so her diagram shows listed repositories rather than everything the Bundle gives Claude.